To steer Claude toward using a tool only from code inside the code execution sandbox, instead of calling it directly, drop the `"direct"` value from that tool's list of permitted callers in the Claude API request. The list is the `allowed_callers` property, and `"allowed_callers": ["code_execution_20260120"]` is such a setting. The origin of each call is visible afterward: `tool_use` blocks in the response carry a field named `caller` that says which caller invoked the tool.